### What do I keep after `agents.New` returns?

*I've built plenty of stateless API integrations, so my habit is to construct everything per call and throw it away. With Claude Managed Agents in Go, is there anything from the agent creation response I should hang on to?*

Keep the agent's ID. Agents in Claude Managed Agents are persistent objects, so the pattern is to create one once and reference it afterwards. Save the ID that `agents.New` (`client.Beta.Agents.New` in Go) returns, and hand that same value to each `sessions.New` (`client.Beta.Sessions.New`) call:

```go
Agent: anthropic.BetaSessionNewParamsAgentUnion{
    OfString: anthropic.String(storedAgentID),
},
```

Here `storedAgentID` is the value you saved. Calling `agents.New` in the request path is the habit to drop. In production, the create call runs during setup, and incoming requests only start sessions against the agent that is already there.